**Q: I've deployed plenty of automation, but agents are new to me. How should a financial firm think about where a person has to sign off?**

Anthropic's article "Building AI agents for financial services," dated October 30, 2025, advises teams to identify which agent actions will require human-in-the-loop authorization, meaning a person authorizes the action. An action can land on that list for either of two reasons: the risk it carries, or a regulatory consideration.

High-risk actions get an additional design question. Teams should consider how the system can fail in a known safe state. The article applies this to the system "agentic or otherwise," so the question covers your conventional automation as well as the agent.